**What changes for billing once I switch off operator-only authentication on my Claude Platform OAuth app?**

From then on, a customer can be billed only through that customer's own access token. If a Claude API request in linked billing (beta) carries just your operator service account, the account that operates your app, it gets 403 `user_profile_not_billable`. The customer still shows as **Linked**, so that label won't warn you.

What to do depends on which tokens you kept. With the customer's access token in hand, send the request with it, and refresh the OAuth tokens first if it has expired. Without a refresh token for that customer, or when the refresh comes back with `invalid_grant`, link the customer again.